**Q: I'm budgeting for our upgrade from Claude Fable 5.1 to Claude Fable 5.2 and assumed the newer model costs more per token. How much extra should I plan for?**

The per-token price goes down. Claude Fable 5.2 (`claude-fable-5-2`) costs $8 USD per million input tokens and $40 USD per million output tokens. Claude Fable 5.1 (`claude-fable-5-1`) costs $10 USD per million input tokens and $50 USD per million output tokens.

As a worked example, one million input tokens plus one million output tokens comes to $48 USD on Claude Fable 5.2, against $60 USD on Claude Fable 5.1. That is $2 USD less on the input side and $10 USD less on the output side for the same token counts.